"Stateless" is the word for how the Claude Messages API handles conversations: it keeps no conversation state from one call to the next. Each request therefore has to include the entire prior conversation in its `messages` array, the list of turns that Claude reads. The exception is an application that uses a message thread. In the Anthropic Python SDK, a follow-up question travels with everything said before it:

```python
import anthropic

client = anthropic.Anthropic()
response = client.messages.create(
    model="claude-opus-5-6",
    max_tokens=1024,
    messages=[
        {"role": "user", "content": "Suggest a name for a bakery."},
        {"role": "assistant", "content": "How about Golden Crumb?"},
        {"role": "user", "content": "Give me a slogan for it."},
    ],
)
```